**The subagent prompt and live previews**

A subagent's prompt determines whether there is anything to preview on its thread stream in a Claude Managed Agents (beta) multiagent session. Live previews are text deltas sent during generation, and they cover plain assistant text only. The prompt therefore has to set an order: the subagent first writes its answer as a plain assistant message in its own thread, and only afterward reports to the coordinator. The report itself travels as `agent.thread_message_sent`, which is not previewed.